**Porting note: moving an Admin API report from Python to TypeScript**

A reporting job written in Python has to run in a TypeScript service. It reads the organization record, the member list and the rate limit reports through the Admin API, which every SDK has offered under its beta organization accessor since the releases of August 26, 2026.

The Python original:

```python
org = client.beta.organization.retrieve()

for user in client.beta.organization.users.list(limit=10):
    print(f"{user.id}: {user.email} ({user.role})")

client.beta.organization.rate_limits.list(model="claude-opus-5-6")
client.beta.organization.workspaces.rate_limits.list("wrkspc_...")
```

`retrieve()` takes no arguments and returns information about the organization that the caller belongs to. The first rate limit call reports for the organization, here narrowed to `claude-opus-5-6`. The second reports for the single workspace whose ID it receives. The `model=...` and `group_type=...` filters are optional.

Little redesign is needed, because the common Admin API operations keep one shape across SDK languages and only their spelling changes. In TypeScript the arguments become an object and multi-word sub-resources become camelCase, so `rate_limits` is written `rateLimits` and `api_keys` is written `apiKeys`:

```typescript
for await (const user of client.beta.organization.users.list({ limit: 10 })) {
  // one member per iteration
}
```

Paging carries over as well. In Python, `limit=10` is the size of each page and not a ceiling on the total, since the iterator keeps fetching; in TypeScript, `for await` auto-pages. The rate limit lists are paginated too, so the port should page through them like any other list instead of assuming one response holds everything.